**The `server-side-fallback-2026-07-01` beta header**

`server-side-fallback-2026-07-01` is the beta header to send when a refused Claude Sonnet 5.6 request should be retried on the server with the default fallback model. It goes together with this field in the Messages API request:

```json
"fallbacks": "default"
```

Server-side fallback is in beta on the platforms that support it. The retry depends on the fallback model accepting the request. Claude Sonnet 5, for example, doesn't accept mid-conversation tool changes.